**Q: The user typed something while my app was holding Claude's `wait` call. Do I queue it until the job finishes?**

No, stop holding. With async tools on the Claude Messages API, answer the `wait` call and place the user's text last in that same message, after any late results from running calls. If a call stays running, Anthropic recommends appending a space and then this text to the end of the wait answer's `content`:

```text
If a message from the user follows that you have not answered and it needs a tool call, make that call now. Otherwise write your reply in a response with no call, even if you can only say that the work is still running. Do not call wait in that response.
```